Before applying for discounted Claude seats, a lab should ask its institution whether a campus Claude agreement already exists. Where one does, the account administrator is the person to contact. Where no enterprise agreement is in place, a small research group is the intended audience for the Claude Team plan for scientists. An institution that wants Claude Enterprise for itself can use claude.com/contact-sales, and a member of Anthropic's team will get in touch.